# Reference card: changing effort in the middle of a conversation

**What it is.** Effort is the Claude Messages API setting for how many tokens the model spends. A per-message `output_config` gives a later part of the conversation a different level, and the prompt cache is preserved.

**Typical use.** A tutoring app holds easy exchanges at a low level, then raises the level when a student posts a hard proof.

| Model | Notes on the per-message change |
| --- | --- |
| Claude Fable 5.1 | Supported, with the cache preserved. |
| Claude Opus 5.5 | Supported, with the cache preserved. |
| Claude Opus 5 | Available on supported platforms, with the cache preserved. Incompatible with disabled thinking. |
| Claude Sonnet 5.6 | Available on supported platforms, with the cache preserved. |

**Warning for Claude Opus 5.** A per-message change combined with `thinking: {"type": "disabled"}` returns a 400 error, and so does that thinking value at `xhigh` or `max` effort. Leave the `thinking` field out (it is `Thinking` in C# and Go), or send `thinking: {"type": "adaptive"}`.

**What a switch does not do on Claude Opus 5.** Dropping the level for a recap turn changes the volume of thinking. It is not a dependable way to get a brief recap, so state the desired length in the prompt.

**Warning for Claude Sonnet 5.6.** The pair of levels that worked on Claude Sonnet 5.5 may not be the right pair now, because the calibration differs. The baseline has also moved: the default is `medium`, one level beneath earlier Sonnet models that support effort. Retest both levels after a migration.